500 MB and 1 TB are the two figures to plan around when storing files on Claude Platform. A 600 MB file is over the per-file maximum of 500 MB, even if the organization has plenty of room left. The 1 TB figure is the total storage that one organization gets. Both limits belong to the Files API, the feature that uploads files so Messages API requests can reference them by `file_id`.